**Looking up Wrike work from Claude**

Finding work in Wrike and reading it from Claude is the job of five tools. Searching is covered by `search_items` and `search_spaces`. Reading is covered by `get_item_details`, `get_items_children` and `get_my_inbox`, whose names refer to item details, child items and the user's inbox. Each of the five is part of the Wrike plugin listed in the Claude marketplace.